**Fetching a user profile with a gcloud access token**

The command `gcloud auth application-default print-access-token` supplies the bearer token when you look up a Claude user profile through Google Cloud. Set `ANTHROPIC_GOOGLE_CLOUD_PROJECT` to your project and `USER_PROFILE_ID` to the profile's `uprof_...` ID, then send the request with the version header.

```bash
curl https://claude.googleapis.com/v1/projects/$ANTHROPIC_GOOGLE_CLOUD_PROJECT/locations/global/claudeOrganization/invoke/v1/user_profiles/$USER_PROFILE_ID \
    -H 'anthropic-version: 2026-10-21' \
    -H "Authorization: Bearer $(gcloud auth application-default print-access-token)"
```

The request is the Google Cloud (Anthropic managed) version of the beta Get User Profile endpoint.